`session.thread_status_terminated` signals that a session thread in Claude Managed Agents (beta) has terminated and accepts no further input. Archiving and unrecoverable errors are example causes. An advisor thread has another one: it terminates when its consultation ends. For the threads of a workflow run, the server does the archiving itself.